Foundry direct is the connection path in which the Claude add-in calls an organization's Microsoft Foundry resource directly. For Claude for Outlook to work on it, the IT team deploys a supported model in Microsoft Foundry and keeps the default deployment name, which is one of these:

* `claude-opus-4-7`
* `claude-opus-4-8`
* `claude-opus-5`
* `claude-opus-5-5`
* `claude-sonnet-5`
* `claude-sonnet-5-5`

Outlook ignores a deployment with any other name.